**Q: My hunch is that the "average cost per lead" figures I find online don't say much about my own ads. Does Anthropic's ad-manager skill agree, and what does it compare against?**

A: It agrees. The diagnostics reference of the ad-manager skill in the Small Business plugin sets its campaign status cutoffs relative to the account's own trailing 90-day average, not to an industry benchmark. The reason it gives is that "Benchmarks from the internet do not know this owner's market." Its worked example shows the method: Okonkwo Mechanical paid USD 76 per lead over 30 days against its own trailing 90-day average of USD 58, which the reference reads as 31% worse and labels Watch.